A clinic owner doing her own billing has two drafts. One lists just "J45" for a patient's asthma. The other uses I50.9 for a note that reads "acute on chronic systolic heart failure". The `icd10-cm-skill` in Anthropic's Claude for Healthcare plugin would correct both. It tells Claude never to output a bare category, because J45, F32, E11 or N20 alone are not billable codes, and every code must be carried to its full billable length. Asthma with no severity documented becomes J45.909. The skill also requires using the documentation when it is specific, so the heart failure note is coded I50.23, not I50.9. Its stated reason is that under-coding documented detail loses exactly as much as over-inferring detail that the note never gave.